**/pinecone:query**

`/pinecone:query` is one of the slash commands in the Pinecone plugin for Claude Code, which integrates the Pinecone vector database. It searches Pinecone indexes interactively. The user specifies an index name and a namespace, and may also specify a reranker, a component that reorders search results. The reranker is optional.

```
/pinecone:query
```